**Q: We might run the Ship Your First Managed Agent workshop with everybody on one API key. What stops participants' agents and stores from getting mixed up?**

The workshop, from anthropics/cwc-workshops, anticipates that case: its CLAUDE.md notes that a whole room may share one API key. To keep people's resources apart, it gives Claude Code a rule with three pieces:

- Cloud resources are created only through `state.sync(...)`.
- Every `name=` argument uses `state.name(...)`.
- Every `metadata=` argument uses `state.owner()`.

The file says of this pattern that "this is what keeps people's resources apart." The rule covers any Claude Managed Agents cloud resource that Claude Code creates while implementing `agent.py`. The file `state.py` is listed among the workshop's fixed files, so Claude Code is told not to edit it.